4,096 characters is the ceiling for every string an executor puts in a download report for the browser use tool (`browser_toolset_20260801`) on the Claude API, and those strings must be free of control characters and Unicode line or paragraph separators. The limit covers `download_id`, which must also be non-empty, along with `url`, `path` and `error`. A reported `size_bytes` is a non-negative integer. No extra fields are allowed beyond those that the entry's `type` declares, whether `download_started`, `download_completed` or `download_failed`.